**I heard that Claude Desktop on 3P keeps everything local. Does that mean nothing leaves my laptop?**

No, only part of that is right. In Claude Desktop on 3P, the setup where Claude Desktop runs on a third-party provider your organization configures, your conversation history, projects, and memory are stored on your own computer. Inference doesn't happen there, though. Prompts, responses, files, and tool outputs still go to your organization's inference provider, which may be Amazon Bedrock, Google Cloud's Agent Platform, Microsoft Foundry, or the organization's own LLM gateway. A file you give Claude in a chat is therefore sent to that provider, even though the record of the chat is kept on your device.